`/v1/messages`, the Messages API endpoint, is where an application calls Claude's computer use tool, using the `computer` toolset or tool. Adding this entry to the `tools` array declares the toolset version:

```json
{"type": "computer_toolset_20260801"}
```

Claude then gets 17 member tools, among them `screenshot`, `left_click`, `type` and `zoom`, and the application runs each call in an environment it controls. Claude Managed Agents is not a route to the same capability: computer use is not available there, so an agent built on Managed Agents cannot use it.